From $139 USD to $716 USD per run is a wide spread in price, yet the setups inside it could all land on similar scores. The low end was Claude Opus 5.5 orchestrating Claude Sonnet 5.5 subagents, and the high end was Claude Fable 5.1 alone at `high` effort. Leaving out configurations that used Claude Fable 5.2, any two setups with mean F1 above 0.80 had overlapping run-to-run ranges on Anthropic's internal defect-search benchmark (Claude Managed Agents). Means could still differ measurably: Claude Opus 5.5 alone scored 2.3 points higher at `high` than at `medium`.